"Handle All Events Gracefully" is a best practice in the Team Chat webhook guide of the partner-built Zoom plugin, found in Anthropic's knowledge-work-plugins repository. It calls for a `default` case in the `switch` that routes Zoom webhook events, one that logs the unsupported event and still returns status 200 with `{ success: true }`:

```javascript
switch (event) {
  case 'bot_notification':
    return handleBotNotification(payload, res);
  default:
    console.log('Unsupported event:', event);
    return res.status(200).json({ success: true });
}
```

The guide warns that a handler lacking this case crashes on new events.